**Security posture events and OCSF: an overview**

The Open Cybersecurity Schema Framework (OCSF) is an open schema for describing security events. Anthropic's Compliance API reports Security posture activities, and a defined mapping translates each one into an OCSF class and a set of attributes. The translation is work for your own pipeline. It sits between two steps: first you read the activities, then you map them, and only then do you store them.

The mapping targets OCSF 1.6.0, and every mapped event declares that version along with its origin through three constants:

- `metadata.version` is `1.6.0`.
- `metadata.product.vendor_name` is `Anthropic`.
- `metadata.product.name` is `Compliance API`.

Later OCSF releases treat some attributes differently, so a team that validates against another version has to check each attribute against it. In 1.7.0, `metadata.uid` names the OCSF event itself, while the identifier from the originating system goes in `metadata.original_event_uid`. In 1.9.0, `actor.app_name` is deprecated in favor of `actor.application`.

An OCSF event also states its class and the operation that it reports. The `org_security_control_attestation_updated` activity belongs to Entity Management, which has `class_uid` `3004` and falls under `category_uid` `3` (Identity & Access Management). Events in this class describe an operation on a managed entity, and the entity in this case is the organization's attestation for a security control.

Class and operation combine into `type_uid` by the formula `class_uid * 100 + activity_id`. For class `3004` and `activity_id` `1` (Create), the result is `300401`.